ONLYOFFICE Developer Tools is a plugin listed in the Claude marketplace. It supplies agent skills for building integrations with ONLYOFFICE developer SDKs and tools, among them the Embed SDK, the Plugins SDK, the Document Builder API and the Conversion API. According to the listing, the plugin's README names the skills that it currently ships.